**Can a header alone affect replayed thinking?**

*I've diffed two Claude API request bodies and they're identical. Only the headers differ. Can that matter for preserved thinking?*

Usually it can't. The preserved-thinking prefix check verifies that the conversation before a replayed `thinking` block is unchanged, and request headers aren't part of the prefix it compares. One exception exists: a beta that makes the API inject a tool server-side, such as code execution or the web-search fallback. Such a beta changes the tool set even though the body stays identical, and the tool set is something the check does compare. When the bodies match, look at whether a tool-injecting beta was enabled on one request and absent on the other.